Months ago, a developer at an energy-reporting platform pasted a list ID into a config file, and the onboarding script has reused it for every new client since. The script also checks each client's approval once and never again.

Both habits need changing on a platform that offers Enterprise Frontier Safeguards (EFS), Claude's customer-controlled storage for retained prompts and responses, through Amazon Bedrock. New end customers are checked against Anthropic's newest eligibility list, whose ID starts with `elst_`. The Python SDK fetches it through a beta method:

```python
client = anthropic.Anthropic()

page = client.beta.user_profiles.eligibility_lists.list(
    policy="efs_edc_20261119",
    limit=1,
)
```

Existing end customers need their approval status tracked over time. `client.user_profiles.retrieve(profile_id)` returns the user profile, the record that identifies the end customer to Anthropic, and `programs.efs.status` reads `active` when the profile is approved. An end customer who loses approval should be taken off EFS.